Minor updates to Anthropic's PHP SDK keep arriving in a dog-grooming scheduler's dependency file, and the developer applies every one. She expects that one of them will eventually move her requests to Claude API version `2026-10-21`, yet the default version has stayed the same.

This is how Anthropic's client SDKs are designed. Each major version of a client SDK sends one API version by default, so updates within the same major version leave that default where it is. The route to a new API version, `2026-10-21` for example, is an upgrade to a new major version of the SDK. For the scheduler, that means deliberately raising the major version of the `anthropic-ai/sdk` package. The same rule applies to the client SDKs in the other languages.